Noor leads a small web team and is deciding whether a sample agent app is close enough to their tooling to fork. She wants to know what runs on the server, what runs in the browser, and which libraries come along.

The app is the AskUserQuestion HTML previews demo for the Claude Agent SDK (anthropics/claude-agent-sdk-demos), a TypeScript branding assistant that shows Claude's question options as HTML cards.

Its server, `server.ts`, is a Node.js HTTP server. It uses the `ws` library for WebSocket communication and `tsx` for TypeScript execution. It calls the SDK's `query()` function and maps SDK stream events to status updates.

Its client is a React 18 app built with Vite. DOMPurify sanitizes the preview HTML, and react-markdown renders Claude's text output. A team already working with Node.js, React and Vite, as Noor's does, will recognize the core of that stack.